The `--config` flag of `/tunnel-client doctor`, the command that shows how a Claude Enterprise MCP tunnel client connects to Anthropic, takes a path that depends on the deployment. Helm uses `/etc/tunnel-client/config/tunnel-client-config.yaml`, and Docker Compose uses `/etc/tunnel-client/config.yaml`.

On Helm, replace `<pod>` with the pod's name:

```bash
kubectl -n mcp-tunnel exec <pod> -c tunnel-client -- \
  /tunnel-client doctor --config /etc/tunnel-client/config/tunnel-client-config.yaml
```

On Docker Compose, start in the deployment directory:

```bash
docker compose exec tunnel-client /tunnel-client doctor --config /etc/tunnel-client/config.yaml
```